**MCP in the Claude Academy Bedrock course: just defining tools, or the client side too?**

The client side is covered as well. The "Model Context Protocol" (MCP) section of Claude with Amazon Bedrock introduces MCP, then has lessons on MCP clients and project setup. Defining tools with MCP and the server inspector come next, followed by implementing a client.

Tools are not the only thing you define. Resources get two lessons, one on defining them and one on accessing them. Prompts also get two, on defining prompts and on using prompts in the client. An MCP review lesson and a quiz on Model Context Protocol finish the section.